The Google Drive connector in the Claude apps lets Claude search, read, and create files in your Drive. After you have connected your Google account, you switch the connector on inside a conversation. Select **+** at the lower left of the message box, look for **Google Drive** under **Connectors** or **Plugins**, and turn it on. From there, ask a question that depends on your files, or ask Claude to create a file.